# Configuration review: leaving server-side Auto mode checks off in Claude Desktop

**Under review.** A team's LLM gateway forwards Claude Desktop requests to the Claude API but doesn't yet pass the provider's Auto mode review through. The `managed-config.txt` file in a device's diagnostic report lists:

```text
inferenceGatewayAutoModeServerChecks = false
```

The team proposes keeping **Server-side Auto mode checks** off permanently, so that Claude Code's built-in safety check reviews Auto mode actions.

**Finding 1: the setting doesn't preserve the check.** The built-in check ends for all organizations on February 16, 2027, and no setting brings it back. Afterward, users on devices with this key at `false` can still meet approval requests and refusals.

**Finding 2: Code sessions can lose the check sooner.** Because this gateway forwards to the Claude API, Anthropic can end the check early for the organization's Code sessions. Having **Server-side Auto mode checks** off is one case in which Code then asks the user to approve actions that need a review, or refuses them. A missing result and a refused review request are others.

**Finding 3: the early end has limits.** It doesn't reach tasks or scheduled tasks in the Claude tab, or sessions whose provider answers that it doesn't run the review or has turned it off.

**Finding 4: the general end does reach tasks.** In Claude Desktop 19.9903.1 or later, when a task, or a scheduled task in either tab, would have switched to the built-in check, actions needing a review are refused with no approval prompt. For a task, every shell command in Auto mode is among them. If Claude keeps trying such actions, the turn or run stops.

**Requested change.** Meet the gateway requirements, test each model that users can select, and set the key to `true`.